**`error.details.error_code` on Get File Metadata**

`error.details.error_code` is the location in the response body where the Claude API's Get File Metadata endpoint, `GET /v1/files/{file_id}`, reports a specific error code. A code such as `cmek_key_disabled` appears as the value at that path: inside `error`, inside `details`, under the key `error_code`. That particular code arrives with HTTP status 400.